Error handling in a law firm's Slack provisioning service switches on the `error_code` field. It crashes on some `400` responses where that field is missing, always after an attempt to change how Claude takes part in a channel.

That setting is `reply_mode` in the Claude Tag API, a beta for Claude Enterprise organizations only, and a refused reply mode comes back in one of two forms:

| The refused request | `error_code` |
| --- | --- |
| Also set the channel up | `slack_channel_set_up_settings_refused` |
| Didn't set a channel up | None |

For example, a request that sets up a channel where Claude hasn't been used and asks for `{"type": "thread"}` gets the first form. An update that sends `null` to a channel that already stores a mode gets the second. The service needs to treat `error_code` as optional on these responses and handle a bare `400` as a refusal.